The operator of a fleet-maintenance assistant wants to replace the key that encrypts stored credentials on a self-hosted Claude Managed Agents server, but the PostgreSQL database holds credentials encrypted under the old one.

During a rotation, `store.credentials_encryption_keys_retiring` holds earlier keys that the server can still decrypt with. The old key goes in `CMA_STORE__CREDENTIALS_ENCRYPTION_KEYS_RETIRING`, and the new key, 32 random bytes in base64, goes in `CMA_STORE__CREDENTIALS_ENCRYPTION_KEY`. The retiring setting needs `store.credentials_encryption_key` to be set, and it applies only with `store.backend: postgres`.

Both are environment only, so the server won't start if either is in the YAML settings file. On Docker Compose, passing a new variable means adding its name to the `environment:` list of the `cma-server` service in `docker-compose.yml`, setting its value in `.env`, and running `docker compose up -d`.